The `workflow_run.status_idle` event is emitted for each dynamic workflow run that a session budget pauses in Claude Managed Agents. When such a run resumes, it gets `workflow_run.status_running`. Between the two, a `user.interrupt` sent at the budget cap ends none of the open runs, because the budget has paused them already. Resumption comes from an accepted update to the session's budget.